Agent productivity and cost per ticket differ from many other ticket routing metrics in that their targets are stated as changes. Once a new routing system, such as one using Claude, is in place, aim for a 10–20 percent improvement in agent productivity, tracked as tickets resolved per agent per day or hour. For cost per ticket, the average cost to resolve each one, many organizations aim for a 10–15 percent reduction, although benchmarks vary widely.